One model name sits hard-coded in a fitness coaching app's backend: `claude-haiku-5-5`. The team is now adding Amazon Bedrock next to the Claude API and assumed that the same string would carry over.

It does not carry over, because Claude Haiku 5.5's model ID depends on the platform. Both Amazon Bedrock options add a prefix, while the other platforms share the plain ID.

| Platform | Model ID |
| :-- | :-- |
| Claude API | `claude-haiku-5-5` |
| Microsoft Foundry | `claude-haiku-5-5` |
| Claude Platform on AWS | `claude-haiku-5-5` |
| Claude Models on Google Cloud (Google managed) | `claude-haiku-5-5` |
| Claude Models on Google Cloud (Anthropic managed) | `claude-haiku-5-5` |
| Amazon Bedrock | `anthropic.claude-haiku-5-5` |
| Amazon Bedrock (bedrock-runtime) | `global.anthropic.claude-haiku-5-5` |

The fix is to move the ID into per-platform configuration. Claude Platform on AWS deserves a separate entry from Amazon Bedrock: despite AWS in its name, it takes the unprefixed `claude-haiku-5-5`.